**Five mistaken beliefs about bringing certificates to an MCP tunnel in Claude Enterprise**

**"The upload went through, so the CA is fine."** A certificate authority (CA) that uploads successfully hasn't been proven to meet all the requirements that apply to your own certificates. Check any server certificate that you issue from it as well.

**"An intermediate CA would be rejected if it were a problem."** The upload raises no error for an intermediate. It still fails the type requirement, which calls for a private, self-signed root, and the effect appears at request time: on a tunnel with no other CA, each request fails.

**"A root that is publicly trusted is the safest choice."** Anthropic refuses a publicly trusted root. The tunnel's CA has to be private.

**"RSA works everywhere."** For the CA key, the certificate option decides. "Your own server certificate" accepts RSA of 2,048 bits or larger, as well as ECDSA. "Your own CA" accepts only ECDSA, and that key can't have a passphrase.

**"`ExtendedKeyUsage` is mandatory and `AuthorityKeyIdentifier` is optional."** For a server certificate that you issue, it is the other way around. `AuthorityKeyIdentifier` must be there, and it must match the `SubjectKeyIdentifier` in the CA certificate. `ExtendedKeyUsage` is tested only when it exists, and in that case `serverAuth` has to be among its values. A certificate without the extension meets this rule, while one that has the extension but lacks `serverAuth` does not.